Two versions of a chess-coaching app are being compared. Version B logs more reasoning-loss entries per request than version A, and the team is ready to revert it, but B's players also stay for much longer lessons.

The metric is measuring lesson length. With preserved thinking on the Claude API, a `thinking` block goes stale when the conversation before it is edited, and that stale block fails the prefix check again on every later request. One edit early in a lesson keeps producing entries until the lesson ends, so entries per request only ever rise as conversations grow.

Report two other things: how many conversations had a first break, and the turn at which that break happened. Those figures let the team compare A and B regardless of how long players stay.